**Q: What scopes do I need to manage opening hours in Zoom Contact Center through the API?**

Zoom Contact Center calls these business hours. The Zoom plugin for Claude (`anthropics/knowledge-work-plugins`) covers them in the Operating Hours table of its granular OAuth scopes reference. Creating, getting, updating and deleting all use the singular `business_hour` resource:

```
contact_center:write:business_hour:admin
contact_center:read:business_hour:admin
contact_center:update:business_hour:admin
contact_center:delete:business_hour:admin
```

The listing endpoints switch to plural names. Business hours themselves are listed with `contact_center:read:list_business_hours:admin`. The business hours' queues are listed with `contact_center:read:business_hours_queue:admin`, and their flows with `contact_center:read:business_hours_flow:admin`.